`unreadable` in `sensitivity_labels.type` tells an AI security server that an uploaded file can hold a Microsoft Purview sensitivity label but Anthropic couldn't read one. It appears in the beta file checks of Inference hooks for Claude Enterprise. A rule that denies it blocks old Office files with no label. It also blocks encrypted newer Office files and PDFs needing a password or key when they have no readable label, and files with any other `unreadable` reason, such as damage. A rule that allows it can be bypassed, because a person can cause the answer, for example through encryption.